**Where is the password for the `pg_dump` connection test?**

One prerequisite for upgrading self-hosted Claude Managed Agents on Kubernetes is confirming that `pg_dump` reaches the database, and that test needs the database password. Assuming the deployment was installed with the defaults, the password is kept inside the cluster, in the Kubernetes Secret named `cma-server-db`.